Setting up an AKS pod to call the Claude API through Entra Workload Identity involves two unrelated audiences. One is the app registration you create in your Microsoft Entra tenant to stand for the Claude API. The other applies to the Kubernetes service account tokens that Entra receives, and it belongs on the managed identity's federated credential. Entra fixes that second value, and it is `api://AzureADTokenExchange`.